**Permissions for a spend reporting job (Claude Platform on AWS)**

A scheduled job that pulls cost figures calls `GET /v1/organizations/analytics/cost`, and one that pulls usage figures calls `GET /v1/organizations/analytics/usage`. Both routes belong to the Usage and Cost Analytics API. Pointing the job's IAM statement at a workspace ARN changes nothing, because these permissions are account-scoped and call for `Resource: "*"`. The cost call is authorized by `ListAccountCost`, and the usage call by `ListAccountUsage`.